# How to Overlap Tool Execution in a Claude API Agent Loop

Parallel tool use means that Claude calls several independent tools in one response. The feature saves time only when the application handles those calls correctly. These steps cover that handling, plus an earlier start for streamed responses.

**1. Check that parallel calls are allowed.** Look through the code that builds requests and confirm that it doesn't disable them.

**2. Separate the tools by risk.** Tools with side effects or ordering requirements may need to stay sequential.

**3. Run the independent calls concurrently.** A loop that awaits each tool in turn adds their durations together. In this Python sketch, `run_tool` and `independent_calls` are the application's own names:

```python
import asyncio

async def run_independent(independent_calls, run_tool):
    return await asyncio.gather(
        *(run_tool(call) for call in independent_calls)
    )
```

**4. Send all results back together.** Every result goes in a single user message, ahead of any text in that message.

**5. With streaming, start read-only tools early.** Each tool call in a streamed response closes with its own `content_block_stop` event. At that event the loop can launch an independent, read-only tool while the rest of the response is still arriving. The normal rule is to check the stop reason, the value that says why the response ended, before running any tool. An early start deliberately breaks that rule, and for that reason it is restricted to read-only tools.

**6. Guard the early start at both ends.** Before launching, validate the parsed input against the tool's schema. Once the response is over, read its stop reason. Keep the early result only if the stop reason is `tool_use`, and discard it for any other value.